Lyft picked Claude for its customer support assistant after running comprehensive tests across multiple AI models. The team measured the accuracy of responses and how well each model could carry the tone and persona of Lyft's brand. Elyse Hovanesian, Lyft's Product Lead for AI in Support, gave the result: "In both of those cases, we found that Claude models were best for Lyft's needs."